**Q: I help administer our organization on the Claude API, and I think there's one endpoint that shows both the spend limit each member is under and how much they've spent so far. Is that right?**

Yes. The Claude API calls it List Effective Spend Limits, and it is a GET request to this path:

```
GET /v1/organizations/spend_limits/effective
```

The endpoint lists two things for every member of the organization. The first is the member's effective spend limit. The second is the member's period-to-date spend, meaning the amount spent so far in the current period. Because the listing covers both values, you can compare each member's spending with their limit using this one endpoint.